**Q: Isn't an `approved` set redundant? My Python client for Claude Managed Agents async tools already waits for the `user.tool_confirmation` echo before running a custom tool.**

It isn't redundant, because the confirmation you see may not be one you sent. With async tools, the agent writes scripts that call its tools, and a script holding a Developer API key or a Claude API access token can confirm its own call, so don't give the agent one. As a guard, add a call's ID to `approved` only when your own client allows it. The run function raises `PermissionError` for an `ask` call missing from the set, and the failure goes back as an error result. A foreign confirmation therefore never makes your client execute the tool.

```python
try:
    if call.evaluated_permission == "ask" and call.id not in approved:
        raise PermissionError("this client didn't approve the call")
    text, is_error = run_custom_tool(call) or "(no output)", False  # your code
except Exception as error:
    text, is_error = f"{call.name} failed: {error}", True
```